An analyst named Fatima notices that her market-research agent's final reports omit figures it clearly read early in the run. The transcript shows only one-line notes after each document.

Her application uses tool-result clearing in the Claude API (the `clear_tool_uses_20250919` edit, beta `context-management-2025-06-27`), which replaces older tool results with placeholders. Once it fires, those results are gone from the conversation; only the record of the call remains. When the agent comes to write its synthesis, it has two options. It can work from its own notes plus whichever recent results survived, or it can call the tool again to re-fetch what was cleared.

Thorough notes make the first option fine. Sparse notes like these mean the synthesis misses details the agent saw but never recorded. Tuning `keep` and `trigger` shifts where the agent lands between notes and re-fetching.